**Porting Claude Tag domain entry code between SDK languages**

Moving code that manages a Claude Tag Bundle's allow and block entries to another language means renaming fields. Rust code selects requests through `request_match`, which is the API's `match`. Ruby code lists HTTP methods under `http_methods`, which maps to `methods`. Java and PHP use camelCase, so `pathPatterns` and `readOnly` stand for `path_patterns` and `read_only`. C# and Go capitalize the first letter: `Match`, `PathPatterns` and `BundleDomainID` correspond to `match`, `path_patterns` and `bundle_domain_id`. All belong to the Claude Tag API, in beta and open only to Claude Enterprise organizations.